A request setting that worked on one Claude model is not guaranteed to be accepted by the next. Reasoning before an answer is supported across all models, yet the values a Messages API request may use to configure it, along with the default behavior, vary by model. An application that sends `{"type": "disabled"}` should confirm that each model it targets accepts that value. The per-model setting in question is the `thinking` field.